The maintainer of a board-game rules assistant has a Python app, an agent built on the Claude Agent SDK, a Claude Code habit, and one old shell script that reads `$ANTHROPIC_API_KEY`. She is tired of copying a key into each.

One `ant auth login` covers most of them. This browser sign-in from the `ant` CLI for the Claude API stores a profile with a short-lived token, and later `ant` commands and SDK calls find it automatically. Her Python app works with a bare `Anthropic()` client. Claude Code and the Claude Agent SDK resolve profiles the same way, with one exception: when `CLAUDE_CONFIG_DIR` is set and that directory has its own profile (named `claude-code-` plus eight characters). The shell script is left out, because anything that reads `ANTHROPIC_API_KEY` directly does not work from the login.